Access Transparency is unsuited to real-time alerting. The feature, which logs views of covered content by Anthropic personnel to the Compliance API Activity Feed, delivers each event within 2 business days of the access that it describes. Any SIEM (security information and event management) alert or scheduled export that consumes these events should use a lookback window of the same 2 business days. The `accessed_at` timestamp still reflects when the view took place, even when the event shows up later.